Azure account identifiers accompany every call to Claude made through Microsoft Foundry, under both the Hosted on Azure and Hosted on Anthropic options. Microsoft supplies them and Anthropic receives them. Among them are the tenant, the subscription, and the Foundry resource that the call went to.